**Q: Reviewing a customer DPA as processor. It has no cap on our liability and pins all data to one country. What does Claude do with those under dpa-review?**

The dpa-review skill, from the privacy-legal plugin in Anthropic's claude-for-legal repository, covers both in its processor-side review. It labels uncapped processor liability a "bet-the-company" risk and tells Claude to answer with the team's playbook position on liability for data. Hard data residency, which restricts data to a single country or data center, is flagged because it may not match the processor's architecture. For that clause Claude applies the playbook position on data location and also confirms what the company can actually commit to, so the redline on the Data Processing Agreement doesn't promise more than that.